**What does `self_hosted` mean on a Managed Agents environment?**

*A teammate's notes mention a `self_hosted` environment for Claude Managed Agents. That sounds contradictory to me, since the whole product is supposed to be hosted by Anthropic. Which part would we be hosting?*

You would be hosting tool execution. An environment in Claude Managed Agents describes where the agent's tools run. Normally that place is a sandboxed container that Anthropic provisions for every session, meaning every run of the agent. Choosing a `self_hosted` environment swaps that container for a worker of your own, and the agent's tools execute there.

So the two ideas fit together: Managed Agents remains a hosted agent, and `self_hosted` changes the location where the tools do their work.